**Added to the default prompt or replacing it**

One role can give two teammates in a Claude Code agent team different system prompts. A teammate in its own pane (split-pane mode) does not get Claude Code's default system prompt, because the role's text replaces it. A teammate viewed through the agent panel (in-process mode) keeps the default prompt and has the role's text attached as extra instructions. The text in question is the body of the subagent definition named at spawn time. This behavior is part of agent teams, the experimental feature activated by `CLAUDE_CODE_EXPERIMENTAL_AGENT_TEAMS=1`.